**Exercise: read this code execution response**

A Claude API request included the code execution tool and asked for a histogram. Its response contained these two blocks:

```json
{
  "type": "server_tool_use",
  "id": "srvtoolu_01B3C4D5E6F7G8H9I0J1K2L3",
  "name": "bash_code_execution",
  "input": {"command": "python /tmp/hist.py && ls /tmp/hist.png"}
},
{
  "type": "bash_code_execution_tool_result",
  "tool_use_id": "srvtoolu_01B3C4D5E6F7G8H9I0J1K2L3",
  "content": {
    "type": "bash_code_execution_result",
    "stdout": "/tmp/hist.png",
    "stderr": "",
    "return_code": 0,
    "content": []
  }
}
```

**1. The request declared `code_execution`. Why is the call named `bash_code_execution`?**
Supplying the tool automatically grants Claude two sub-tools. `bash_code_execution` runs shell commands, while `text_editor_code_execution` views, creates and edits files, code included.

**2. How is the result tied to its call?**
The result block's `tool_use_id` equals the `id` of the `server_tool_use` block, whose `input.command` holds the shell command.

**3. Which fields describe the outcome?**
The outer `content` is a `bash_code_execution_result` with `stdout`, `stderr`, `return_code` and an inner `content` list. A `return_code` of 0 means success.

**4. The command succeeded. Why is the inner `content` empty?**
Capture covers only files left at the top level of `$OUTPUT_DIR`, the new, empty directory given to each Bash call. The image went to `/tmp`, so it stayed in the container and produced no `file_id`.

**5. What prompt change helps?**
Claude's tool description says to share files by copying them to `$OUTPUT_DIR`, yet the `content` list is never shown to Claude. An app that needs the image should ask Claude to copy it and list the directory in one command:

```bash
python /tmp/hist.py && cp /tmp/hist.png "$OUTPUT_DIR/" && ls "$OUTPUT_DIR"
```

The file name in the `ls` output then confirms the capture.